# Self-test: reading `usage` when compaction is on

Four exercises cover token accounting for threshold compaction, the beta feature of the Claude Messages API (header `compact-2026-01-12`) that summarizes older context once input tokens reach a trigger. They refer to this response fragment:

```json
{
  "usage": {
    "input_tokens": 23000,
    "output_tokens": 1000,
    "iterations": [
      { "type": "compaction", "input_tokens": 180000, "output_tokens": 3500 },
      { "type": "message", "input_tokens": 23000, "output_tokens": 1000 }
    ]
  }
}
```

**1. How many tokens are billed?**
Add up every entry of `iterations`: 203,000 input tokens and 4,500 output tokens. The top-level fields total the non-compaction iterations only, so they omit the sampling step that wrote the summary. That step is billed and counts toward rate limits.

**2. Why do the top-level numbers equal the `message` entry?**
It is the only non-compaction iteration here. As the final iteration, its counts also show the effective context size after compaction.

**3. The next request sends the same `compaction` block back and stays under the trigger. What does `usage` show?**
The `iterations` array is still present, as it is on every response with the beta enabled. It has no `compaction` entry, because such an entry appears only when the request triggers a new compaction. Re-applying an old block adds no compaction cost, and the top-level fields are accurate for that request.

**4. Can one request compact twice?**
Yes, when it uses server tools such as web search. The trigger is checked at the start of each sampling iteration, so it can fire repeatedly, depending on the threshold and on how much output is generated. Code that looks for a single compaction per request would miss the others.